**Q: I've been running Claude Tag in a busy Slack channel for a while and want to tidy up. Can I have it delete some of its replies, plus a couple of my own posts?**

It can delete some of its own replies, but none of your posts. Claude Tag can delete only messages that the conversation's current session posted. That rules out your messages, anyone else's messages, and any message Claude posted before that session started.

Claude deletes a message only when someone in the conversation explicitly asks. Make the request in the thread where Claude posted the message:

```
@Claude delete that reply
```

Check that you have the right message before asking, because the deletion is permanent.